# How to Choose a Claude Model with a Simple Evaluation

Picking a Claude model for an app affects both quality and cost. A team that defaults to the smartest model can be surprised by its API bill, and a team that grabs the cheapest model may get output that doesn't hold up. A small evaluation, run before any production code is written, settles the question with evidence.

An evaluation here means a set of example inputs that you run through each model and score against what good output means for your use case.

1. **Collect examples.** Take 20 or 30 representative inputs from your actual workload. That many is enough to start, and nothing elaborate is required.
2. **Define good output.** Decide what an acceptable response looks like for this use case, since that is what you score against.
3. **Run Claude Haiku first.** Haiku is the lowest-cost tier. If its quality holds on your examples, stop here and keep the savings.
4. **Step up to Claude Sonnet if Haiku falls short.** Use the same examples and the same scoring.
5. **Reach for Claude Opus only when the task needs it.**

The stopping rule is that the right model is the cheapest one whose output you would actually ship. Different tasks stop at different tiers. For a two-sentence definition, Claude Haiku 4.5 is plenty. For drafting a regulatory response, the same comparison would probably end on Claude Opus 5. The evaluation keeps the same shape in both cases.